Claude Haiku 5.5 is priced from $0.10 for input and $0.50 for output per million tokens, and its comparative latency is Fastest. That makes it the quickest and least expensive when set beside Claude Fable 5.2, Claude Opus 5.6 and Claude Sonnet 5.6. It offers a 1M-token context window, 128K max output, `medium` default effort and a June 2026 reliable knowledge cutoff. Its thinking is adaptive, but unlike those three models it is not marked always on.